Once a host and port such as `mcp.example.com:443` is allowed on a self-hosted Claude Managed Agents server, every path there is reachable by MCP requests, at the choice of anyone able to save an agent or start a session. Naming only `https://mcp.example.com/tickets` for beta workload authorization grants doesn't narrow that reach, because the `urls` list in `agent_identity.wag.authorization_servers` places no limit on those requests.